The `ant` CLI exposes Claude Platform's Workload Identity Federation (WIF) management endpoints under three names, one each for service accounts, issuers, and rules:

```
ant organization:service-accounts
ant organization:federation:issuers
ant organization:federation:rules
```

Authentication matches the SDK. The CLI sends the access token found in `ANTHROPIC_AUTH_TOKEN`, which must carry the `org:admin` scope. In an automated workload, the CLI performs the federation exchange itself, trading the workload's identity token for an access token.